**I'm new to this and run a small support team. I assumed the Zoho Desk connector on the Claude marketplace only dealt with tickets. Am I wrong about that?**

Tickets are one of four kinds of records it handles. According to its Claude marketplace listing, the Zoho Desk MCP connector can retrieve and manage tickets, contacts, accounts, and support activities. An AI assistant using the connector can therefore work with contact and account records and with support activities as well as with the tickets themselves. The listing uses two verbs for all four kinds of records, retrieve and manage, and it says the connector lets AI assistants interact with this customer support data using natural language.